**Q: I built a server with `createSdkMcpServer()` and passed it in my subagent's `mcpServers`. Now I get a `CLAUDE_SDK_AGENT_IN_PROCESS_SERVER` warning and the server seems to be missing. What happened?**

The server object is in the wrong place. The TypeScript Agent SDK has two fields named `mcpServers`: one on `Options` and one on `AgentDefinition`, the type that configures a subagent. The agent's field is an array of `AgentMcpServerSpec` entries, the MCP server specifications for that agent. A server made with `createSdkMcpServer()` belongs in the `mcpServers` field of `Options`.

On TypeScript Agent SDK v0.3.327 or later, a server object passed in the agent's field is ignored, and the SDK emits the warning you saw. Move the object to `Options` to fix it.